A stargazing app's developer wants Claude requests routed to wherever Amazon Bedrock has capacity, and hunts for a "worldwide" value to put in the Python client's region setting.

None is needed. On `bedrock-runtime`, global routing comes from the `global.` prefix on the model ID, and the client can still name an ordinary AWS region:

```python
from anthropic import AnthropicBedrock

client = AnthropicBedrock(aws_region="us-west-2")

message = client.messages.create(
    model="global.anthropic.claude-opus-4-6-v1",
    max_tokens=256,
    messages=[{"role": "user", "content": "Explain a meteor shower to a child."}],
)
```

cURL works likewise: the host can be `bedrock-runtime.us-west-2.amazonaws.com` while the model ID in the path starts with `global.`.

Claude Opus 4.6, like other models numbered 4.6 or lower, doesn't support API version `2026-10-21` on Bedrock. The latest SDK sends that version by default, which can cause a 400 error. Installing with `pip install -U "anthropic[bedrock]<2"` gets the last major version before it.